**Finding the guidance in a Go service's response**

Fleet routing at a courier company runs through a Go service that calls the Messages API. After enabling consultation with a stronger model, the engineer wants to know where the guidance lands and whether the working model also sees the stronger model's reasoning.

In the Claude advisor tool (beta, header `advisor-tool-2026-03-01`), the advisor model's answer goes back to the executor, the faster model doing the routing, as an `advisor_tool_result` block. The same block is present in the response's `content`, which the Go and C# SDKs spell `Content`. The executor is given just the advice text; the advisor's thinking is not passed along. It then carries on generating, informed by what it read. Whether the engineer can read the block depends on the advisor: `claude-opus-5-6` returns encrypted advice, while `claude-opus-4-8` returns advice the application can read.